Fake requests, timeouts, crashes on unfamiliar events, missing records of activity and hardcoded secrets are the problems a Zoom Team Chat webhook server should guard against. Five habits address them: verifying every signature, answering quickly, handling every event gracefully, logging webhook activity, and keeping secrets in environment variables. Together they make up the best practices listed in the Team Chat webhook guide of the partner-built Zoom plugin, published in Anthropic's knowledge-work-plugins repository.